Under the portfolio-rebalance-review skill, one of the workflows in Anthropic's Claude for Financial Advisors plugin, an advisor's remark that a system isn't connected, or that none is, does not decide the matter. The skill's stated reason is that advisors often don't remember what they connected. Claude is told to look for each system's tools, in its tool list or through `ToolSearch` where the session offers it, before naming any system as unconnected. When it does name one, it presents this as its own finding and not as something the advisor reported.